Given one session ID from a billing question, how can a translation agency's support console show the cost code on that Cowork cloud session right now? The developer's first version pages through the entire session list until the ID turns up.

For a Claude Enterprise organization eligible for tags, the Compliance API's transcript endpoint is more direct. Its response includes the session's current tags at `session.tags`.

```bash
curl --fail-with-body -sS \
  "https://api.anthropic.com/v1/compliance/apps/sessions/remote/cse_01WpQrStUvXyZaBcDeFgHjK6/messages" \
  -H "x-api-key: $ANTHROPIC_COMPLIANCE_ACCESS_KEY" \
  -H "anthropic-version: 2026-10-21"
```

One field in that response can mislead: `claude_project_id` is always `null`, even for a session in a project. Because a session in a project can have `{}` as its tags, the console should follow an empty result by checking the session's entry on `GET /v1/compliance/apps/sessions/remote`, which shows project membership. The key needs the `read:compliance_user_data` scope.